# Review comments on a Claude Enterprise SCIM rollout plan

The plan under review reads:

```
1. Team Admin opens User provisioning in Claude
2. Select SCIM directory sync, click "Save changes"
3. Connect the IdP afterwards
4. Create seat groups only; skip role groups
```

**Line 1.** Configuring provisioning in Claude takes the Owner role, so an Admin is not enough there (Admin is the required role in Claude Console). The plan also assumes single sign-on is done. Confirm that domain verification and SSO configuration with the Identity Provider (IdP) are complete first.

**Lines 2 and 3.** The order is reversed. The IdP has to be connected to Anthropic before SCIM is enabled: click "Setup SCIM" or "Manage SCIM" beside SCIM directory sync, follow the WorkOS setup guide, and paste the WorkOS values into the IdP's Anthropic application. Only Invite only and Just-in-time (JIT) can go without that connection.

Saving at line 2 is the dangerous part. "Save changes" starts the initial provisioning, for JIT as well as SCIM, and anyone not yet assigned to the Anthropic application is deprovisioned. Assign everyone first. If the admin console offers a preview of the sync, look at how many members it will remove and cancel when the count is unexpectedly high.

**Line 4.** With group mappings the requirement runs the other way. Role-based groups are mandatory for every user who needs an account, and seat-tier groups are the optional ones. Create one IdP group per role, plus seat type groups unless the plan is single-seat Enterprise. Then toggle on Enable group mappings, click "Add" next to each role and select its group from the dropdown. The person making the change must be in a group mapped to Owner. Any group name is accepted, though including `anthropic-claude-` or `anthropic-console-` makes the groups easier to identify.